A clinical operations lead wants to see which studies in patients have already been registered for a disease her company is eyeing. Some of the work she cares about is European, so she asks what Anthropic's Bio-Research plugin offers for that.

The plugin, part of the `anthropics/knowledge-work-plugins` GitHub repository, has a Clinical trials category. Its files refer to the category with the placeholder `~~clinical trials`, meaning whatever trials tool the user has connected. One server is included: ClinicalTrials.gov, the NIH/NLM clinical trial registry. The EU Clinical Trials Register appears in `CONNECTORS.md` as another option for the category, so it is not among the included servers.

She could use the European register because the plugin is tool-agnostic: any MCP server (the integration type that links the plugin to a data source) in the category works.